**My SEP is for an MCP extension, so I assume the formal review entry should point at a PR in the extension's own repo. Correct?**

That assumption is wrong. In the Model Context Protocol (MCP) SEP review queue, an entry for formal review links to the SEP pull request in the specification repository, https://github.com/modelcontextprotocol/modelcontextprotocol. (A SEP is a proposal to change the MCP specification.)

Extensions Track SEPs follow the same rule: they are proposed in the specification repository and not in an extension repository. Linking to a proposal in an extension repository is possible for a pre-review entry, which is an early feedback discussion, but formal review needs the pull request in the specification repository.